**Q: What can MagicSchool actually produce for a teacher?**

Over a dozen kinds of artifacts, meaning finished documents and materials, according to Anthropic's case study on MagicSchool. A teacher supplies a simple prompt, and the platform generates the item. The range runs from instructional material such as curriculum plans and quizzes to student-support and reporting documents such as behavior support plans and report card comments. MagicSchool is an AI copilot for K-12 educators and students that uses Claude, and it aims to save teachers time on this kind of administrative and prep work.